Counts disagree in a theater's cue-sheet tool: the local database knows twelve instruction folders for Claude, and the API's list returns eleven. Fetching the missing one by ID gives a 400 error. The mismatch appeared after the team stopped sending `skills-2025-10-02`.

The folders are Agent Skills, and the likely cause is a Skill with no versions. The beta allowed deleting a Skill's only version. A Skill emptied that way has no current version to return, so without the header `GET /v1/skills/{skill_id}` returns a 400 error and list responses omit the Skill.

There are two ways out. Uploading a version to the Skill ends the state, so it shows up in lists again. If nobody needs it, `DELETE /v1/skills/{skill_id}` still works. Without the header, deleting a Skill's only version returns a 400 error.